**The `system` and `tools` arguments in a support chatbot call**

`system` and `tools` are the arguments of `messages.create` in the Anthropic Python SDK that give a Claude support chatbot its identity prompt and its tool definitions. Anthropic's insurance example imports `IDENTITY` (the identity prompt), `TOOLS` (the definitions) and `MODEL` (`"claude-opus-5-6"`) from its `config.py`, and its callers set `max_tokens` to 2048. With `client` as an `Anthropic()` instance:

```python
response = client.messages.create(
    model=MODEL,
    system=IDENTITY,
    max_tokens=max_tokens,
    messages=messages,
    tools=TOOLS,
)
```